**Eight hours to build, reviewed weekly by 16 leaders**

Roughly eight hours of work with Claude produced an interactive tool that every one of a company's 16 department leaders went on to review weekly. Anthropic lists it among the results in its case study of Jamf, a software company that manages and secures Apple devices and rolled out Claude Enterprise company-wide. The tool is Jamf's AI Department Scorecard.